Go code that used `relationship` on a beta user profile lost that field in Anthropic Go SDK release 1.69.0, dated 2026-09-01; its replacement was `access_type`, and `external_user_onboarded_at` arrived at the same time. Passing a workspace ID to the user profiles methods came with 1.73.0 on 2026-09-15, through the `workspace_id` parameter. Between those two, release 1.72.0 of 2026-09-10 introduced `external_user_details` and the beta value `user-profiles-2026-09-04`.